**Where to take a problem with Anthropic's sample email client**

The right channel depends on the kind of problem. An API question belongs with Anthropic Support, found at support.anthropic.com. An issue in the sample application itself belongs in the GitHub Issues of `anthropics/sdk-demos`. The application is the Email Agent Demo, built to demonstrate the Claude Code SDK, and Anthropic supplies it as-is, as MIT-licensed sample code for demonstration purposes.